**Where to put the device policy keys for Claude artifact apps**

*Mixed Mac and Windows fleet. Where do the MDM keys that restrict artifact apps in Claude Desktop go? Some of our Claude values are currently under HKCU.*

For installed artifact apps (beta) on macOS, use this domain in a computer-level profile:

```
com.anthropic.claudefordesktop
```

Should a user-level profile set the same key, the computer-level value applies.

On Windows, use this registry path:

```
HKLM\SOFTWARE\Policies\Claude
```

Your existing values need attention. Once `HKLM` holds a Claude value, Claude ignores values under `HKCU`, so move them and keep all your Claude keys in `HKLM`. Update Claude Desktop first, to 6.6395.1 or later on macOS and 6.6395.0 or later on Windows.